**Q: Anthropic Compliance API: how do I read what was said in one chat?**

A: Call the Get chat messages endpoint with the chat's ID in the path:

```
GET /v1/compliance/apps/chats/{claude_chat_id}/messages
```

It retrieves two things for that specific chat: the message history and file metadata. The file part is metadata, so the bytes of a file referenced in the messages come from a different call, `GET /v1/compliance/apps/chats/files/{claude_file_id}/content`, which downloads the binary content. The broader `GET /v1/compliance/apps/chats` endpoint serves another purpose, listing chat metadata with filtering.